**Q: Our mobile team wants Claude to build and run their iPhone app from Code in Claude Desktop on 3P. Is that possible, and what do their Macs need?**

Yes. Set the boolean `iosSimulatorEnabled` ("Allow the iOS Simulator", since version 19.9903.0) in the managed configuration:

```json
{
  "iosSimulatorEnabled": true
}
```

It shows the iOS Simulator in Code, the app's coding surface, on macOS 15 or later with Xcode.

Two behaviors are worth knowing before you enable it. Claude's simulator tools build and run apps outside Code's sandbox. And the screenshots and app debugging data from the simulator go to your model provider.